**Questions teams ask when adopting Claude Slides**

Claude Slides lets a person ask for a deck in any conversation with Claude and then edit, present or download it beside that conversation.

*We can't find Slides anywhere. Who can fix that?*
On a Team or Enterprise plan, an owner can. The owner turns it on under Organization settings > Artifacts.

*Can several of us edit one deck at once?*
Yes, provided the teammates have edit access. They can work in the deck at the same time as its creator, and the slide thumbnails indicate who is on which slide.

*A partner can't open the share link. What do we send?*
Send a file made with Download. Among the formats are Web page (.html), Current slide as an image (.png), and two PowerPoint versions, one labeled "current fonts" and one "basic fonts."

*Our company uses Google Slides. Can a deck go there?*
It can if you've connected Google Drive to Claude. The path starts in Share: choose Export, then select Google Slides under Send to. The result is a copy in your Google Drive that you can edit.

*We already have decks saved as PowerPoint files. What about those?*
For a deck that is already a PowerPoint file, Claude can do its work inside PowerPoint itself.